**Turning a Claude style token name into a CSS value**

To use a host token such as `border-radius-md` in the stylesheet of an MCP App, an interactive interface shown inside a Claude conversation, a developer makes two changes to the name. First, two dashes go in front of it. Second, the result is wrapped in the CSS `var()` function. The radius token becomes `var(--border-radius-md)`, and the background token `color-background-primary` becomes `var(--color-background-primary)`:

```css
.my-app {
  background: var(--color-background-primary);
}
```